Asking Claude to "model the returns" or for a "back of the envelope" view of a private equity deal uses two of six trigger phrases for one skill. The other four are "returns analysis", "IRR sensitivity", "MOIC table" and "what's the return at". Such requests fit the moments when someone is sizing up a deal, stress-testing assumptions or preparing investment committee (IC) returns exhibits. The skill that these phrases trigger is returns-analysis, published in Anthropic's GitHub repository anthropics/financial-services.